**A helper's relative path can land in a system folder**

A file named with a relative path might end up under `/` on macOS and Linux or in `System32` on Windows, places that users can't write to. This can happen to the script that supplies Claude Desktop on 3P with its inference token, since its working directory may be such a system folder and relative paths resolve from there. The remedy is to use full paths for all reads and writes in the credential helper.